A low cache hit rate on the Claude API often prompts developers to move breakpoints around, yet three design questions deserve an answer beforehand. Does the system prompt vary between requests? Does the tool set or the model change during a conversation? Do side calls, such as a summarizer or a sub-agent, rebuild the prompt differently from their parent? Any yes breaks the prefix match that caching depends on. These architectural choices outweigh the position of `cache_control` markers and should be corrected first.